**Worked example: one lead, from arrival to contract, with Zapier for Real Estate**

This example follows an imagined agent and matches each step of her work to a task that the Claude marketplace listing for the Zapier for Real Estate plugin describes.

**A lead arrives.** The agent wants a quick first contact. The listing says the plugin can text new leads within minutes.

**The calls pile up.** With several people waiting to hear from her, she needs an order to work in. Ranking who to call first is one of the plugin's listed tasks.

**The conversation ends.** After a call she has new details to record. The plugin can find the contact, update it, and add a note and a task.

**A property comes to market.** Her client decides to sell, and the plugin can post the new listing.

**The deal goes under contract.** At this stage the plugin can open a Dotloop loop.

For these tasks the agent has two ways of running the plugin: once from a chat, or as an automation. She might ask in a chat for the ranking of calls on a busy morning, and prefer an automation for texting new leads.

Her other tools may be covered too. The listing states that the plugin works through Zapier with Brivity, Sierra Interactive, Wise Agent, BoomTown, Real Geeks, Homebot and Fello, so an agent who uses Wise Agent or Real Geeks will find that product among the seven named.